A board game shop's assistant recommended the wrong expansion after last week's change, and a customer noticed before the team did. The developer wants checks that use the shop's real titles and that run in the build pipeline instead of depending on someone chatting with the bot.

An eval suite, a set of test cases for an agent's behavior, is what is missing. The Claude Code plugin that ships with Claude for commerce, Anthropic's open-source blueprint for shopping and merchant agents, builds one:

```
/author-commerce-evals
```

The command produces three things. It creates a runner for the suite, it writes the first cases against your own catalog, and it adds a replay gate for CI (continuous integration). Because the cases draw on the shop's catalog, they concern its own games instead of the fictional data in the blueprint's examples. The repository README explains how to install the plugin.